**`inferenceVertex` keys shared with Google Cloud's Agent Platform**

`inferenceVertexOAuthClientId`, `inferenceVertexOAuthClientSecret` and `inferenceVertexCredentialsFile` are key names that two providers share in Claude Desktop on 3P. One is Claude Models on Google Cloud (Anthropic managed), the Claude API operated by Anthropic and billed through Google Cloud. The other is Google Cloud's Agent Platform (formerly Vertex AI), which Google manages. If you move from Agent Platform to the Anthropic-managed service, write a new configuration, and use Claude API model IDs in it, such as `claude-sonnet-5-5`.